A job scheduler that must decide when to put a rate-limited Claude API request back in line can take the delay from the 429 response itself. The wait, expressed in seconds, is in the `retry-after` header. The scheduler should also handle the header being absent: a 429 produced by the usage tier's monthly spend cap omits it, and resubmitting that request will not succeed until access resumes.